**Q: How do I page through the usage report, and why did my saved cursor return a 410?**

When a response from the legacy Claude Enterprise endpoint `GET /v1/organizations/analytics/usage_report` has `has_more` set to true, pass its opaque `next_page` cursor as the `page` parameter and leave every other parameter unchanged. When `has_more` is false, `next_page` is null and you are done.

```bash
curl -G https://api.anthropic.com/v1/organizations/analytics/usage_report \
    -H "Authorization: Bearer $ANTHROPIC_API_KEY" \
    -d 'starting_at=2026-09-01T00:00:00Z' \
    -d "page=$NEXT_PAGE"
```

Here `$NEXT_PAGE` holds the previous response's `next_page` value. HTTP 410 means the cursor expired, which can happen after the underlying data refreshes (typically every 4 hours). Pagination must then restart from the first page. The API key needs the `read:analytics` scope.